A user reports that an old claude.ai chat no longer accepts messages, although its history is retrievable with the Compliance API's Get chat messages. One cause in a Claude Enterprise organization: the chat belonged to a classic project that was upgraded to the new projects experience, and Delete project later removed the session in the cloud behind it. Losing the session does not remove the chat, but anything held only by that session can be lost. If the chat itself should go, the endpoint to call is Delete chat, which is permanent.